**Dynamic filtering in the Claude API web fetch tool**

Dynamic filtering is a capability of the web fetch tool on the Claude API. It keeps the boilerplate of fetched web pages out of the model's context. Because less page text enters the context, the application uses fewer input tokens. It is the input-cost lever to reach for when fetched pages are a source of bulk in a workload, and like other changes that reduce what the model reads, it should be checked against the project's eval.